**Double-encoding Zoom meeting UUIDs**

Double-encoding means running a value through `encodeURIComponent` twice. The REST API common-errors reference in the partner-built Zoom plugin for Claude applies it to any Zoom meeting UUID that starts with `/` or contains `//`. The encoded value then goes into the meetings URL, with `headers` holding the request headers.

```javascript
// UUID starts with / or contains // → double-encode
const uuid = '/xyzAbC123==';
const encoded = encodeURIComponent(encodeURIComponent(uuid));
fetch(`https://api.zoom.us/v2/meetings/${encoded}`, { headers });
```